**The GKE upgrade finished before the sandbox migration did**

Suppose a Google Kubernetes Engine (GKE) cluster was upgraded while its self-hosted Claude Managed Agents install still depended on the Agent Sandbox `v1alpha1` API, and now sessions get no sandbox at all. Look at the GKE version. From 1.37.2-gke.1325000 onward, GKE has removed `v1alpha1`, and sandboxes that never moved to `v1beta1` cannot start. Running the move to `v1beta1` looks like the obvious fix, but do not begin with it. When the stored-versions check or the Helm manifest check reports `v1alpha1` on such a version, the procedure to follow is cluster recovery.